A product manager at an online language school, Tomás, has sketched a reminder feature on a whiteboard. It needs a planned sequence of messages, wording for each step, a way to set the messages off, a record of who receives them and what those people want, and a spot inside the app where learners read them. The school uses Novu, and he wonders how much of this list one Claude plugin addresses.

The Novu plugin in the Claude marketplace has skills for all five items. Planning the sequence corresponds to designing workflows. The wording corresponds to authoring Dashboard step content. Setting messages off is triggering notifications. The recipients and their choices fall under managing subscribers and preferences. The reading spot inside the app is Novu's in-app Inbox, which the plugin has skills for adding.

Tomás can check his whiteboard against the plugin's listing at claude.com/marketplace/plugins/novu.